Launching an app after Claude has built it on Bubble involves deploying it, which Bubble's Claude marketplace listing describes as a one-click action, and publishing it to the App Store and Google Play Store. The user does both in the same place. For apps made from Claude through the Bubble MCP, which is in beta, that place is the Bubble editor.